**`output_config` on a system message**

A `role: "system"` message in the Claude API's beta Messages endpoint may include its own `output_config`. Fields placed there, such as `effort`, apply per turn. The `format` field is an exception: it remains top-level only. An empty `{}` is accepted when the message carries content, but a system message that has neither content nor any `output_config` fields is rejected.

```json
{"role": "system", "output_config": {"effort": "high"}}
```